The Intuit QuickBooks plugin is set up in Claude in two steps: the user adds it from Plugins and connects their Intuit account. For anyone coming from the older Intuit QuickBooks connector, the Claude changelog of December 7, 2026 advises two follow-up steps once the switch is done, namely moving automations and skills over and disconnecting the older connector.